**I'm new to this. What counts as a "tool" for a Managed Agents agent, and how many can it have?**

An agent's optional `tools` array in Claude Managed Agents covers three kinds. The first is the pre-built Claude Agent tools, added with the type `agent_toolset_20260401`. The second is MCP tools, added with the type `mcp_toolset`. The third is custom client-side tools. All three kinds share the same array, which holds at most 256 entries. This TypeScript SDK example adds the pre-built toolset and switches off two of its tools:

```ts
const agent = await client.beta.agents.create({
  name: "Coding Assistant",
  model: "claude-opus-5-6",
  tools: [
    {
      type: "agent_toolset_20260401",
      configs: [
        { name: "web_fetch", enabled: false },
        { name: "web_search", enabled: false },
      ],
    },
  ],
});
```